A request that relies on defaults for the preserved-thinking check may behave differently from one Claude model to another and from one surface to another. In some cases the Claude API records the check (whether each thinking block matches the conversation that produced it) without enforcing it. To get known behavior on models like Claude Mythos 5.2 and Claude Haiku 5.5, state the intent in the request: fail with `"error"`, or keep serving with `"drop_block"`. The field that takes this value, and should never stay unset, is `prefix_mismatch_behavior`.